A developer who submits asynchronous Claude requests and returns five weeks later is past the window for fetching the answers. The window lasts 29 days, and its clock begins when the batch is created, so time spent processing is part of it. This availability period governs results from the Message Batches API, the Claude API feature behind `POST /v1/messages/batches`.